# Support reply: "Our download count and the Activity Feed disagree"

> Our sync job pulled archives for many plugins through the Plugins API. The Compliance API Activity Feed shows only a few events, some of them for the same version. Is something broken?

Thanks for the report. Both observations fit how the Plugins API for Claude Enterprise works.

**Why there are fewer events than downloads.** The feed leaves out every download of an organization-owned plugin's archive. For member-owned plugins it can record a `claude_plugin_archive_accessed` event, but the files are returned even when no event is written. The feed is therefore unsuitable as a complete download list.

**Why one version appears several times.** Each repeated download of a member-owned archive can produce one more event. To match events to your job, compare IDs. The event gives the API key as `api_actor`, plus the plugin, marketplace, version and owning member, all without names.

**What to change in the job.** The duplicates suggest that it refetches versions. A version's files never change, and every download uses up part of the limit on read requests, so one fetch per version is enough. Watch each plugin's `served_version_id` and `latest_version_id`, and list its versions when either value is new to you. Store files under plugin ID and version ID. The `Content-Disposition` name derives from the plugin's name and is not unique.

**What the saved copies are good for.** Archives come back exactly as stored. For an organization-owned plugin in a `manual` marketplace, a saved zip can be uploaded unchanged as a new version, provided it meets the current upload requirements.